**"Quick Probes" in the Contact Center Web runbook**

"Quick Probes" is step 6 of the Contact Center Web 5-Minute Preflight Runbook in the partner-built Zoom plugin, published in Anthropic's knowledge-work-plugins repository. It lists three things to confirm in a Zoom Contact Center integration: the engagement context and status APIs return valid values, the start/end flow works once end-to-end for the target channel, and listener callbacks fire on switch and end events without stale state.